To prevent Claude from starting the Explore subagent in Claude Code, you need the rule `Agent(Explore)` and somewhere to put it. In settings, it goes inside the `deny` array under `permissions`, giving `{"permissions": {"deny": ["Agent(Explore)"]}}`. If you would rather supply the rule from the command line, pass it with the CLI flag that accepts `Agent` deny rules, `--disallowedTools`.